Whenever the rules on AI tools at his animal rescue need a tweak, operations manager Tomasz edits the Word file, renames it "final-v3" and emails it around. Nobody is sure which copy counts or how a change becomes official.

Because Claude drafted the AI usage policy, Tomasz can continue that conversation and ask Claude to add a "Policy Amendment Process" section. This is how Claude Academy's "Generate an AI policy" use case suggests formalizing updates that happen between annual reviews. His prompt could read: "Add a 'Policy Amendment Process' section covering interim updates when we adopt new AI tools, after policy violations, when regulations change, or based on sector guidance." The section is optional and meant for organizations that want the procedure written down. The annual review schedule remains in the policy as well.